A wine-cellar inventory app has a shared login helper that sends the caller through a consent flow and comes back with a token. Its developer plans to reuse that helper for calls to Claude Platform on AWS, the Anthropic-operated Claude API that is accessed and billed through an AWS account.

That helper uses OAuth, which Claude Platform on AWS does not currently support. Requests authenticate in one of two ways: SigV4, which signs each request with AWS credentials, or an API key.

With SigV4 in cURL, the `--aws-sigv4` value has the format `aws:amz:<region>:<service>`. The service name is `aws-external-anthropic`, and the region must match the region in the endpoint URL. A mismatch in either returns only a generic signature-rejection error. Temporary credentials (IAM roles, SSO, STS) also need the `x-amz-security-token` header, which the SDK clients handle automatically.